**Claude Opus 5.5 in Claude Code**

Claude Opus 5.5, with the model ID `claude-opus-5-5`, was added to Claude Code in version 2.1.280 on September 22, 2026. That release also made it the default Opus model. It arrived with a 1M context window and a listed price of $4/$20 per Mtok (million tokens). Cache reads were priced at $0.20/Mtok, a figure that belongs to Opus 5.5 alone, because the price of a cache read differs by model. To check whether an installation is at 2.1.280 or later, run:

```
claude --version
```